**`cache_creation_input_tokens` and `cache_read_input_tokens` across runs**

`cache_creation_input_tokens` and `cache_read_input_tokens` are keys in `ResultMessage.usage` in the Claude Agent SDK. On a cold cache, a first run shows mostly the former and a second run mostly the latter. Creation does not reach zero on repeat runs, because the tool-calling loop makes multiple API requests per query and each one extends the cached prefix. It should shrink while reads grow. In this Python example, `options` is a `ClaudeAgentOptions` object.

```python
for i in range(2):
    async with ClaudeSDKClient(options=options) as client:
        await client.query("Coffee, $6")
        messages = [m async for m in client.receive_response()]
    usage = messages[-1].usage or {}
    print(usage.get("cache_creation_input_tokens", 0),
          usage.get("cache_read_input_tokens", 0))
```